**Q: I'm a new admin on our Enterprise plan. Before I dig in, what does the Claude Code analytics page actually show?**

On Claude for Teams and Claude for Enterprise plans, the dashboard at claude.ai/analytics/claude-code has four parts:

* **Usage metrics** cover lines of code accepted, suggestion accept rate, and daily active users and sessions.
* **Contribution metrics** show pull requests (PRs) and lines of code shipped with Claude Code assistance, through the GitHub integration.
* **The leaderboard** ranks top contributors by pull requests or by lines of code.
* **Data export** downloads contribution data as CSV for custom reporting.

Contribution metrics are in public beta and cover repositories on github.com. With GitHub Enterprise Server repositories, Zero Data Retention or customer-managed encryption keys, the dashboard shows usage metrics only.